Priya has decided that her astronomy club's image-processing agent will run its commands on the observatory's own computer, using a self-hosted sandbox in Claude Managed Agents. In that arrangement, tool calls execute on her infrastructure while Claude runs on Anthropic's side. She is now outlining a Go program to pick up waiting sessions and carry out whatever the agent asks for.

That program already exists in the form of prebuilt self-hosted workers. These workers claim sessions from a self-hosted environment and run their tool calls. They come in the `ant` CLI and in three SDKs: Python, TypeScript and Go. Since her other code is in Go, Priya can use the worker in the Go SDK, or she can run the one in the `ant` CLI on the observatory computer.